**Where to find working MCP examples**

Working examples that a developer can adapt to their own needs are found in the Model Context Protocol quickstart, while a walkthrough of the building process is in the Model Context Protocol documentation. Anthropic named both resources in an article dated October 31, 2025. Linking AI to an application this way is open to anyone, because the Model Context Protocol (MCP) is an open-source standard.